**We already maintain JSON Schema files for our REST API. Could I reuse one as is for Claude's responses?**

Possibly, since the format is the same: Claude structured outputs support standard JSON Schema, which you send in `output_config.format` for JSON outputs. Reuse depends on two documented sets of restrictions, the JSON Schema limitations and the complexity limits. Compare your file against both before relying on it.

While you're reviewing it, look for two other things. Objects should list every key, because a map or dictionary type gives Claude no keys to fill. Also, the Claude API doesn't enforce string lengths or some nonstandard keywords, so those rules need a check in your own code. A large schema can add latency too, as the API compiles it before Claude runs.